**Why Claude still answers after Respond in all channels is off**

Claude can keep replying in a Slack workspace or channel after an admin turns off **Respond in all channels** in Claude Tag settings. The cause is an override: that workspace or channel has its own switch on, and the off state above doesn't stop it. Open its page under **Claude's access > Channels** and look beneath the switch for **Set for this channel** or **Set for this workspace**. The link next to that text, **Use inherited setting**, clears the override so the **Slack** page's off state applies.